A person who reaches a usage limit in Claude and holds a limit reset, the occasional offer that restores usage on eligible plans, can act on it from the limit message itself. Someone who wants to use it earlier can open Settings > Usage instead. Both locations carry the same button, labeled "Reset for free," which is currently absent from Claude Code in the terminal or IDE.